To feed an operations dashboard, the developer of a hotel review-reply assistant put a small relay server between his Java app and the Claude API, purely to capture the status code and headers that came back. The usual `create(params)` call gave him only a `Message`.

The relay is unnecessary. In the Anthropic Java SDK, prefixing any HTTP method call with `withRawResponse()` gives access to the HTTP headers, the status code and the raw response body. The call returns an `HttpResponseFor<Message>`, and both that class and `Headers` live in `com.anthropic.core.http`.

```java
import com.anthropic.core.http.Headers;
import com.anthropic.core.http.HttpResponseFor;

MessageCreateParams params = MessageCreateParams.builder()
    .maxTokens(1024L)
    .addUserMessage("Draft a reply thanking a guest for praising breakfast.")
    .model(Model.CLAUDE_OPUS_5_6)
    .build();

HttpResponseFor<Message> message = client.messages().withRawResponse().create(params);
int statusCode = message.statusCode();
Headers headers = message.headers();
```